# Questions from Former Claude Science Desktop App Users

These answers describe Claude Science inside Claude, which replaced the closed Claude Science desktop app.

**Do I have to be at the machine I set it up on?**
No. The old app was used on the computer or server where it was installed. Claude Science in Claude works on the web, desktop, and mobile, and your chats and projects are the same on all three.

**Where did the scientific database connectors go?**
They are in the Claude Science plugins, which provide skills and connectors for scientific databases. In the old app, these databases were featured connectors that were on by default.

**How do I find out which packages produced a table?**
Open the table and select **Details**. You will see the code and the packages behind it, and the same steps apply to figures. This is the equivalent of the old app's Provenance feature.

**Can I rebuild one of my Specialists by hand?**
Yes. Create a new plugin and give it the skills and instructions that the Specialist had. Claude draws on them when they fit the task, or when you select a skill yourself.

**Is there still a Context usage display?**
The information is now under **Compacted conversation**. In a long chat, Claude summarizes earlier messages, and after it has done so you can select **Compacted conversation** to check how much of the context window is filled.